Ingrid is on call for a web service and keeps getting paged at night. She would like something to begin digging into an alert and propose a fix before she is fully awake, but she insists that nothing gets merged without a person saying yes.

The applied cookbook `sre_incident_responder.ipynb` puts Claude Managed Agents, Anthropic's hosted runtime for stateful, tool-using agents, on the on-call path. A pager alert starts a session. The agent investigates and opens a pull request, then pauses for human approval before merging. That pause keeps the merge decision with Ingrid. To build it, she wires the alert webhook, attaches a Skill and custom tools to the agent, and reviews the full run in the Console. The notebook is in the `managed_agents` folder of the `anthropics/claude-cookbooks` repository.